# Design note: an exported type is not an available tool

An application on the TypeScript Agent SDK can see tool input types for tools that its session can't use. Four built-in tools show different kinds of condition.

**Off by default.** `Artifact` publishes a local `.html` or `.md` file as a hosted page or lists published ones. `ArtifactInput` is exported, but Agent SDK sessions start with the tool off. Publishing further requires all of the artifact availability conditions, which an API-key session doesn't satisfy.

**Registered on request.** `RefreshMcpTools` asks connected MCP servers for their tool lists again and applies whatever changed, for one `server` or, with that field omitted, for all of them. Claude Code registers it only if the `env` option sets `CLAUDE_CODE_ENABLE_REFRESH_MCP_TOOLS=1` and the session has one or more MCP servers. The minimum is Claude Code v2.1.211; since the SDK's patch number tracks the bundled Claude Code, that means SDK v0.3.211 or later.

**Callable, yet possibly empty.** The tool named `ReadMcpResourceDirTool` has an input type with a shorter name:

```typescript
type ReadMcpResourceDirInput = {
  server: string;
  uri: string;
};
```

It lists a directory resource's direct children, without recursion, and only on MCP servers that declared support for directory listing. When a session has directory listing turned off, the result holds an empty `resources` list and an `error` field reporting that the feature isn't enabled. Code that handles the result should read `error` before treating the directory as empty.

**Tied to one client flow.** `ShowOnboardingRolePicker` has the input type `{}` because the client owns the role list. During Cowork onboarding it renders clickable chips, the user selects a role, and a matching plugin is installed. The call does not return until the user responds.